Claude's file creation feature can turn raw data into polished outputs. In Anthropic's September 9, 2025 description, a user gives Claude the raw data and gets back four things: cleaned data, statistical analysis, charts, and written insights that explain what matters. Anthropic listed this use under the label "Turn data into insights", as one example of what the feature can do.